A developer of a delivery-tracking app finds that one system feature her app relies on isn't active on the simulated iPhone beside her Claude conversation.

Claude Code Desktop (v19.28495.0 or later) can turn off unused iOS services, such as iCloud and push notifications, to save memory when it boots an iPhone or iPad simulator. Most return automatically, and she can enable the rest in the iOS Simulator pane, a public beta on macOS.

* For a single service, she opens **Device > iOS services**, or clicks the **Some services off** button if it's shown, and selects the service.
* For every service in that simulator, she opens **Device > iOS services** and selects **Turn all on**.

If the **iOS services** menu marks a service **On at next start**, she has to restart the simulator before it can be used.